**Q: For a one-line tagline, the marketing-claims-review skill should hand back the rewritten line itself, right? What happens with longer pieces?**

Right. The skill, part of the product-legal plugin in Anthropic's claude-for-legal repository, scales its suggested revision to the length of the asset.

Short assets, meaning under 50 words or a tweet, headline, one-liner, tagline or short ad, get the actual revised copy, ready to paste. A meta-description of the changes is never acceptable for these.

Assets over 50 words but under 300 get revised copy with the fixes applied inline.

At 300+ words, the skill calls for a bulleted diff summarizing the changes instead of the whole asset, with items such as "Strip Claim 1."